**Estimating from an earlier part's model**

Sometimes a new part is estimated by modifying the model of a different, earlier part and saving the result as a new document. The record has to show where the geometry came from. The claude-for-manufacturing plugin, in Anthropic's claude-plugins-official repository, calls this path B of its geometry estimate contract, marked by `origin: adapted_from_prior`, with the starting model given in `base_model_ref`. Its sample adapts PN-4402-A v7, notes that the version was read again after the run and was still v7, and puts this question to the estimator:

```yaml
questions_for_estimator:
  - "Adapted from PN-4402-A v7: flange_length 2.000 -> 2.394 in (drawing p1, view A, zone B2). Prior model untouched. Confirm."
```